Claude Code Projects, the feature where Claude coordinates related tasks as parallel threads, is available in public beta for Pro, Max, Ultra, Team, and Enterprise plans. Its entry point is the **Projects** item, found in the sidebar at claude.ai/code or in the Code tab of the desktop app. If the item isn't showing in either place, look in the **More** menu or in the tabs of **Your library**.